Keeping thinking turned off on the Claude Messages API is reasonable for existing code that was built and tested while Claude did no reasoning before its answers. This reason is temporary. It holds until the code can be tested again, and it is not a standing argument for leaving thinking off. The option also depends on the model, since many Claude models do not allow thinking to be turned off.